Three teams at a car rental company each hold their own admin credential: one for publishing, one for reporting, and one for access changes. The reporting developer sees throttling although his job makes only about 150 reads a minute, and he proposes requesting a second credential to double his headroom.

A second key would add nothing. The Plugins API for Claude Enterprise organizations counts its rate limits across all of an organization's Enterprise Admin API keys. The 300 reads per minute and 60 writes per minute are shared by every key, so another team's traffic uses up the same allowance as his.

What helps is coordination: the three teams add up their plugin calls and schedule them to fit within the shared limits. Calls to the rest of the Admin API can be left out of that sum, because the Plugins API limits are separate from the organization's other Admin API limits.